Whichever family a Claude API application relies on, Fable, Mythos, Opus, Sonnet or Haiku, at least one version can have its effort level changed mid-conversation, though the version number matters. The qualifying versions are 5.5 for Claude Haiku; 5.6 and 5.5 for Claude Sonnet; 5.6, 5.5 and 5 for Claude Opus; and 5.2 and 5.1 for both Claude Mythos and Claude Fable. Claude Fable 5 does not qualify. These ten models make up the Claude API list for per-message effort, a Messages API beta.